Smart reports are a beta feature of Claude Enterprise plans that cover the work done with Claude, what it costs, and where sessions meet friction. During the beta, which Anthropic announced on September 10, 2026, each organization can run up to 10 reports a month at no charge. The allowance applies to the organization as a whole and is stated for the beta period.